Suppose you want Claude Code to know your coding standards, your workflows and your project's architecture each time a session starts. Those rules need a home that you write yourself and that gets read at the beginning of every session, whether it covers a single project, your personal workflow or your entire organization. That home is a plain-text markdown file named CLAUDE.md, the mechanism meant for deliberately steering how Claude behaves.